Priya builds an internal dashboard for her engineering team. A colleague's service will read developers' Zoom questions and decide which specialist guidance each one needs, and Priya has to know which fields will come back so that she can display them.

The partner-built Zoom plugin in anthropics/knowledge-work-plugins answers this in the routing-implementation reference of its `zoom-general` skill. The router's output is a JSON handoff contract with six fields: `primarySkill`, `chainedSkills`, `confidence`, `rationale`, `needsClarification` and `warnings`. A skill ID, typed as `SkillId`, is a name such as `zoom-rest-api` or `zoom-oauth`. The reference's TypeScript example declares the same shape:

```ts
export interface RouteDecision {
  primarySkill: SkillId;
  chainedSkills: SkillId[];
  confidence: number;
  rationale: string[];
  needsClarification: string[];
  warnings: string[];
}
```

Priya's dashboard therefore needs room for one primary skill, a list of chained skills, one number and three lists of strings.